**Can we sign this?**

Two sentences answer the questions a reviewing lawyer has first: whether the vendor agreement can be signed, and what must change before it is. Beneath them, issues are tallied on a four-colour scale (🔴🟠🟡🟢), with one tally for legal risk and another for business friction. A final line, `**Approval needed from:** [name]`, names the person who has to approve. Together these make up the "Bottom line" part of the memo template in the `vendor-agreement-review` skill from Anthropic's claude-for-legal repository.